Tool result clearing can be switched on with its type name alone. An edit containing just `clear_tool_uses_20250919` leaves every other option at its default, including a `trigger` of 100,000 input tokens and a `keep` of 3 tool uses. This Python SDK request uses the Claude API's beta context editing feature that way:

```python
client = anthropic.Anthropic()

response = client.beta.messages.create(
    model="claude-opus-5-6",
    max_tokens=4096,
    messages=[{"role": "user", "content": "Search for recent news on battery research"}],
    tools=[{"type": "web_search_20250305", "name": "web_search"}],
    betas=["context-management-2025-06-27"],
    context_management={"edits": [{"type": "clear_tool_uses_20250919"}]},
)
```